A nurse on rotating shifts often realizes only afterwards that she spent an hour tense and on edge. She would like her phone to notice the moment and prompt her to calm down. Respiro was designed for that purpose. It is an iOS app for science-backed stress management, created by Kostiantyn Vlasenko and described in Anthropic's profile of him from May 1, 2026.

Respiro detects stress signals from a user's personal devices in real time. It then intervenes with a guided mindful breathing exercise, such as box breathing, at the moment the person needs it most. Vlasenko described it working on himself: nervous before his interview and unaware of it, he got an alert that read, "Mate, you can just go and do a short box breathing session. Box breathing has previously helped you de-stress."